Users added to a Claude for Government organization through its directory can end up with the right seat tier and role automatically. An owner arranges this by linking directory groups to seat tiers and roles in the organization admin portal. The page for doing so is Group mappings, whose tab is shown in the navigation only if it applies to that organization.